**Finding the credit price of a QuickDesign generation**

An exact credit figure for a QuickDesign generation can be computed from the terminal by passing a model slug along with parameters such as `-d <sec>`, `-r <res>` and `--num <n>`. The prices are read from QuickDesign's live registry, and `--category <c>` and `--json` are also accepted. The QuickDesign CLI command for this is `cost`, written in full as `cost [slug] [--category <c>] [-d <sec>] [-r <res>] [--num <n>] [--json]`.